"Which clue-style notes got removed?" asks the editor of a crossword publisher. The developer's first idea is to compare two directory listings of the puzzle agent's saved notes and look for gaps.

A direct query exists. The agent uses a memory store on Claude Managed Agents (public beta), where each change to a memory creates an immutable snapshot called a memory version. Its `operation` field holds one of three values: `"created"`, `"modified"` or `"deleted"`. The `memory_versions.list` method can filter on `operation`, which narrows the result to a single kind of change. In the Python SDK, removals alone are listed with:

```python
for v in client.beta.memory_stores.memory_versions.list(store.id, operation="deleted"):
    print(f"{v.id}: {v.operation}")
```

Swapping in `"created"` shows new notes, and `"modified"` shows edits. Results arrive newest first, paginated, and as metadata only unless `view="full"` is passed.